**Q: Hi all! I'm mapping out notifications for our Linked billing launch. Does Anthropic warn customers as they near their cap, or is it silent until they hit it?**

Anthropic does warn them. In Linked billing, the beta Claude Platform OAuth feature where a customer's Claude organization pays for your app's usage, an email goes out when spend reaches 80 percent of your app's spend cap (the monthly limit on what your app can bill that customer). With a $500 cap, that point is $400. Anthropic also emails when the connection is made and when the customer unlinks your app. The recipients in each case are the members of the customer's organization who hold the Admin or Billing role.